Build is the coding stage of the software development lifecycle, and Anthropic's article "The path to an AI-native SDLC" suggests three maturity levels for it. At Crawl, an engineer agrees the approach with Claude before any code is written, including which files will change and which tests to run, then reviews each edit and command. At Walk, Claude builds from `spec.md` in auto mode, using shared skills, hooks and a well-maintained `CLAUDE.md`. At Run, engineers run several sessions at once, each in its own environment, within set limits and with a clear definition of done.